**`Using standard speed on <model> · fast mode wasn't available`**

`Using standard speed on <model> · fast mode wasn't available` is a Claude Code terminal message seen on Google Cloud's Agent Platform and on Claude Models on Google Cloud (Anthropic managed). The current model's name replaces `<model>`. It reports that the session fell back from fast mode, the quicker and more expensive configuration, to standard speed. To try fast mode again, run `/fast on`.